# How to write tool call and tool result blocks in the Claude Messages API

In the Claude Messages API (`POST /v1/messages`), a `tool_use` block records a tool invocation and a `tool_result` block answers it.

**1. Check the required `tool_use` fields.** The `id` must match `^[a-zA-Z0-9_-]+$`, the `name` must be 1 to 200 characters long, and `input` is a map. Optional fields are `cache_control`, `caller` and `toolset_name`. When the tool is a member of a toolset, `toolset_name` gives the toolset family it belongs to.

```json
{
  "type": "tool_use",
  "id": "call_01",
  "name": "get_order_status",
  "input": {"order": "A-100"},
  "caller": {"type": "direct"}
}
```

**2. Read `caller` to learn what invoked the tool.** The value `{"type": "direct"}` marks an invocation directly from the model. An invocation generated by a server-side tool has `type: "code_execution_20250825"` and a `tool_id` matching `^srvtoolu_[a-zA-Z0-9_]+$`. A third variant has `type: "code_execution_20260120"` and also carries a `tool_id`.

**3. Build the result.** The `tool_use_id` follows the same pattern as the call's `id`. Both `content` and `cache_control` are optional. A plain string is valid content:

```json
{"type": "tool_result", "tool_use_id": "call_01", "content": "Shipped"}
```

**4. Use an array for richer output.** The array may hold text, image, `search_result`, document, `tool_reference` or `browser_state` blocks. A tool reference names a tool through `tool_name`, which is 1 to 256 characters matching `^[a-zA-Z0-9_-]{1,256}$`, and it accepts optional `cache_control`:

```json
{
  "type": "tool_result",
  "tool_use_id": "call_02",
  "content": [{"type": "tool_reference", "tool_name": "get_order_status"}]
}
```